**Q: Claude Enterprise admin. Exact clicks to pull someone's seat, and to give it back later?**

On a Claude Enterprise plan that uses the single Enterprise seat, unassign a member like this:

1. Open Organization settings > Members.
2. Locate the person in the list.
3. Click the dropdown under **Tier**.
4. Choose "No seat assigned."

The person stays in your organization but loses the use of Claude. To give access back, follow the same path and pick "Enterprise seat" from the Tier dropdown. Seat changes on the Members page are available to Admins and above.